Server-managed settings are an organization's Claude Code settings that are fetched from Anthropic's servers. A Claude Code cloud session fetches them when it starts, so they apply in the session without being committed to the repository. There are two exceptions. They aren't available in Claude Tag sessions, and they aren't available on a self-hosted runner that uses Amazon Bedrock or Google Cloud's Agent Platform.